**Getting a user's API key without the chat window**

Marcus wrote an MCP server that pulls forecasts from a weather service, and each user brings their own API key. His workaround has been telling people to paste the key into the conversation.

URL mode elicitation in the Model Context Protocol (specification 2026-07-28) is meant for this: the server directs the user to a secure page, and the key is not exposed to the MCP client. The server delivers this inside `InputRequiredResult.inputRequests`:

```json
{
  "method": "elicitation/create",
  "params": {
    "mode": "url",
    "url": "https://mcp.example.com/ui/set_api_key",
    "message": "Please provide your API key to continue."
  }
}
```

Once the user consents, the client retries the original request with this in `inputResponses`:

```json
{
  "action": "accept"
}
```

That result signals consent, not completion. The same request shape can lead into an OAuth authorization flow or a payment flow; only the URL and the message differ. URL mode may change in future revisions.